**The `initial_events` field of a Managed Agents deployment**

`initial_events` is an array in the `BetaManagedAgentsDeployment` object of the beta Claude API. Initial events are among the things that a deployment binds to its agent so that it can run autonomously. The example response of Unpause Deployment has one event, of type `user.message`, whose `content` holds a text block:

```json
"initial_events": [
  {
    "content": [
      {
        "text": "Compile yesterday's orders into report.md.",
        "type": "text"
      }
    ],
    "type": "user.message"
  }
]
```